**Claude Cookbooks**

The Claude Cookbooks provide interactive Jupyter notebooks that demonstrate how Claude API functionality works. PDF uploads and embeddings are two of the capabilities that the notebooks show. Developers use them to learn through interactive examples and demonstrations. This description of the Cookbooks was given in a reference answer within the evaluation of the Cookbook's own guide on retrieval augmented generation, which Anthropic published on July 2, 2024.